An e-commerce team merges dozens of pull requests a day, but its tech lead wants Claude to examine only the ones one contractor aims at the `main` branch. Her current workaround is to read every automated review and ignore most of them.

Pull request filters on a Claude Code cloud scheduled task's GitHub trigger (research preview) narrow which pull requests start a new session. The available fields are Author (the GitHub username), Title, Body (the description text), Base branch (the branch the PR targets), Head branch (the branch it comes from), Labels, Is draft, and Is merged.

All filter conditions must match for the task to trigger. She adds two filters in the **Edit scheduled task** dialog: Author equals the contractor's username, and Base branch equals `main`. A pull request that meets only one of them starts nothing. She applies the change with **Save changes**.